A support engineer reads through old tickets about a Python server built on FastMCP, an SDK for the Model Context Protocol (MCP). In one ticket, every tool stopped working after a single schema changed. In another, users asked why answers arrived inside an extra layer that nobody had written.

Both symptoms match bugs cited in SEP-2106, an MCP proposal created on 2026-01-06 and now Final. They came from FastMCP's workarounds for object-only schemas. In issue #2455, `$ref` schemas without `type: object` broke all tools on the server. In issue #2421, unexpected `{"result": ...}` wrapping confused users.

SEP-2106 targets the restriction behind those workarounds. A tool's `outputSchema` accepts any valid JSON Schema 2020-12 object with no `type: "object"` requirement, and `structuredContent` accepts any conforming value. The `inputSchema` accepts `$ref` and `$defs` but still requires `type: "object"`. The SEP is a historical record, and the current specification is authoritative.